A CAPA (corrective and preventive action) can be closed with nothing actually fixed when general improvements get listed alongside true corrective actions. The way to tell them apart is whether an action breaks a named link in the causal chain behind the root cause in D4; one that does not is a worthwhile improvement to record elsewhere. The Claude for Manufacturing plugin's root-cause-capa skill applies this link-by-link rule to D5 of the 8D.